**Q: We run the pull request review crew in enforce mode, require `review-crew / people`, and set GitHub's required approvals to 0. That means nobody can merge a risky change without review, right?**

No. In the pull request review crew (`pr-review-crew` in Anthropic's claude-quickstarts repository), `review-crew / people` is the check that counts human approvals, and when GitHub Actions is its source it guards only against honest mistakes. With GitHub's own required-approval count at 0, someone who sets out to skip review can do so, because anyone who can push a branch can add a workflow that sets the same check. The quickstart's hard gate, `gate.yml`, moves the check to your own GitHub App. If you want a person on every change, keep GitHub's count at 1.